**Code review: the reciprocal rank function**

The Python function below comes from the Claude Cookbook's guide to retrieval augmented generation (RAG), published July 2, 2024. It supports Mean Reciprocal Rank (MRR) @k, the metric for how well a retrieval system ranks relevant information.

```python
def calculate_mrr(retrieved_links: list[str], correct_links: set[str]) -> float:
    for i, link in enumerate(retrieved_links, 1):
        if link in correct_links:
            return 1 / i
    return 0
```

**Is returning at the first match a bug?** No. MRR considers only the rank of the first correct result for each query, so later matches are ignored by definition. The metric models a user who starts at the top of the results and shows how quickly that user finds what they need.

**Why does `enumerate` start at 1?** Ranks are positions, so a correct link in first place yields 1/1, second place 1/2 and third place 1/3. A query with no correct link returns 0.

**Where is the mean?** The function handles a single query. The full metric is (1/|Q|) × Σ 1/rank_i, where |Q| is the total number of queries and rank_i is the position of the first relevant item for query i. The caller averages the per-query values, giving a result from 0 to 1, with 1 meaning that the correct result always came first.

**Where does `correct_links` come from?** The caller builds it from the evaluation data:

```python
correct_links = set(item["correct_chunks"])
```

Each `item` is one of the 100 entries in `evaluation/docs_evaluation_dataset.json`. Its `correct_chunks` field holds documentation URLs with section anchors that retrieval should return. The other three fields are `id`, `question` and `correct_answer`, the ground truth answer.